# Configuration review: a draft entry for the local Microsoft 365 connector

A colleague drafted a `managedMcpServers` entry to turn on the local Microsoft 365 connector in Claude Desktop on 3P. This connector is a server built into the app that runs as a local process and calls Microsoft Graph from the device. The draft has these contents:

| Field | State in the draft |
| - | - |
| `tenantId` | Set |
| `clientId` | Absent |
| `url`, `transport` | Set |
| `scope` | Lists read scopes only |
| `sensitivityLabels` | Present, not yet checked |

**Blocking: add `clientId`.** Claude Desktop rejects an entry that lacks either `tenantId` or `clientId`, and the connector then never appears in settings. Use the client ID of the Entra app registered for local mode, not the app registered for the remote connector.

**Blocking: remove `url` and `transport`.** Mixing either field into this entry gets it rejected at parsing, and a `command` field has the same result.

**Verify before rollout: `sensitivityLabels`.** A sensitivity label list that isn't valid also causes rejection. The risk is higher in this deployment because the draft is the only entry in `managedMcpServers`. In that situation, an invalid list makes the app block the tools of every plugin's MCP servers until someone fixes it.

**Question: do users need write tools?** The ticket says they do, yet `scope` lists no write scope. The write tools will be missing or will fail as drafted. Add the matching write scope to the entry, and consent that scope on the app registration too.